Your team has a token for a third-party service that is not an MCP server, it doesn't want that token in a vault, and an agent in Claude Managed Agents needs data from the service. The answer is to move the authenticated request to your side. The agent asks for the call, your own process makes it with credentials that it already holds, and only the result goes back, so the key stays out of the container. CLIs that need a secret work the same way. The mechanism is a custom tool declared on the agent and run by your orchestrator, the process reading the session's SSE stream.